**I set a gateway token on my work laptop, and now Claude Code refuses with `This machine's managed settings require a first-party login`. What triggers that?**

Your administrator's managed settings contain `forceLoginMethod` or `forceLoginOrgUUID`, and neither can coexist with `ANTHROPIC_API_KEY`, `ANTHROPIC_AUTH_TOKEN`, or `apiKeyHelper`, the three ways an LLM gateway credential is supplied.

The same conflict has a second wording. Where managed settings set `forceLoginMethod` to `"gateway"`, or also set `forceLoginGatewayUrl`, Claude Code shows `Administrator policy requires a Cloud gateway sign-in`.

One side has to go: either the administrator takes `forceLoginMethod`, `forceLoginOrgUUID`, and `forceLoginGatewayUrl` out of managed settings, or you drop the gateway credential and use the required sign-in.